**The MCP spec with a stateless core**

A stateless core is part of the version of the MCP spec that Claude supports, according to Anthropic's plugin announcement of September 25, 2026. Developers building MCP connectors for Claude plugins were told that this was the latest spec as of that date. It is commonly referred to as MCP 2.0.